Last spring Gareth answered a document demand from a federal court. Now a deposition demand from a state court has reached his desk at an insurance company, and he is tempted to reuse the earlier timetable.

The subpoena-triage skill in Anthropic's claude-for-legal repository (litigation-legal plugin) warns that subpoena practice varies materially. Federal practice under FRCP 45 differs from state equivalents, and states differ from one another. Local rules, court-specific standing orders and the subpoena type (trial, deposition or document production) matter too. According to the skill, all of these change objection deadlines, place-of-compliance limits, privilege-log requirements and cost-shifting.

For that reason the skill treats the rule researched for this subpoena in this forum as the operative one, and treats every rule it outputs as a starting-point heuristic. Gareth should confirm that the rule is current and check the local variant before asserting it in writing.